**Decision guide: does Ramp Router address your AI cost questions?**

Ramp Router is a product that directs an application's requests to different AI models. The questions below match common cost concerns to what its Claude Marketplace listing says it does.

*Are some tasks running on more capable models than they require?* The listing calls its answer "Route by task." Requests go to models that satisfy your performance requirements at the right cost, so you avoid paying for capability beyond what the work calls for.

*Is it unclear where the AI budget goes?* Ramp Router is described as giving teams a clearer view of AI usage and spend. It shows which models are in use and what that usage costs, which lets teams find opportunities to optimize.

*Would switching models mean rework?* The listing says no rebuild of the application is needed. When models change, the integration stays the same, and you can try new supported models and revise your selections.

*Do you already have a commitment with Anthropic?* Linked billing, a beta feature, is the relevant option. It applies when Anthropic bills your Claude Platform organization directly and you link that organization in Ramp Router. Claude usage there can then be paid with the existing commitment, and pay as you go is the alternative.

*What falls outside linked billing?* Two limits apply. Some credits can't be used, and any subscription charged by Ramp Router is billed separately.